**Version-controlling a team's Claude Code setup**

A team that wants its Claude Code agents, hooks, skills and settings tracked in version control and shared among its members can use the Git workflow it already has. All four kinds of customization sit together in one place in the project, so ordinary commits, pushes and pulls pass them around. That place is the `.claude` directory.